**`span.model_request_end` in Managed Agents**

`span.model_request_end` is the Managed Agents session event emitted when one of the agent's model requests completes. The beta List Events endpoint of the Claude API returns it with the session's other events. Besides `type` and `id`, it has four fields. `is_error` is a boolean or null that says whether the request resulted in an error. `model_request_start_id` holds the id of the matching `span.model_request_start` event. `model_usage` reports the tokens for that single request, and `processed_at` is the completion time.

```
GET /v1/sessions/{session_id}/events?types[]=span.model_request_end
```